**tres-data-collection-commit**, the TRES Finance plugin skill that triggers on-chain data collection (a Commit) in Tres Finance, has three prerequisites. First, the TRES Finance MCP must be connected, with its tools `get_viewer`, `execute`, `build_query` and `introspect` available. Second, the org must be authenticated, meaning that `get_viewer` succeeds and returns an `orgName`. Third, at least one wallet must be onboarded. With no wallets the commit has nothing to collect, and the skill points the user to `tres-wallets-upload` first.